An uploaded image can be used with any current Claude model, because all of them support images. An uploaded PDF calls for a look at which models support PDFs, and other file types call for a look at model support for the code execution tool, each documented separately. The rule behind these cases is that a Files API `file_id` works in a Messages request wherever the model supports the file's type.